**MCP servers with an empty URL in Claude Code**

An MCP (Model Context Protocol) server entry whose URL was left empty once surfaced as a config error in Claude Code. Version 2.1.208, dated July 14, 2026, replaced that error with a different label for the empty-URL case. From then on, the server was listed as "not configured" when the user opened `/mcp`.